`anthropic.advisor` threads in Claude Managed Agents (beta) are spawned by the platform, one for each time the primary thread consults its advisor model. Such a thread ends itself once the consultation completes, and its guidance is handed to the primary thread in an `agent.thread_message_received` event. The reserved name shows up in two fields: `agent_name` on the thread's lifecycle events and `from_agent_name` on the event delivering the advice. Advisor models are not available on Amazon Bedrock.